**Q: I'm brand new to this. Does Claude already come with skills, or do I start with nothing and have to make them all myself?**

Claude comes with built-in skills for common workflows, so you are not starting empty. Skills, which Anthropic calls Agent Skills, are reusable capabilities made from files and folders, and Anthropic describes the built-in ones as letting Claude handle the essentials every team needs. Beyond those, there are two ways to extend the set. You can add your organization's procedures as skills, packaging its knowledge so that everyone gets consistent results, or you can build your own skills from scratch for how you personally work.